**`programs.efs`: retrieve versus list**

`programs.efs` (`Programs.Efs` in the C# and Go SDKs) reports where a customer stands in Enterprise Frontier Safeguards (EFS), for platforms that offer EFS to their customers on Claude Platform. The field has a value when one user profile is retrieved by its ID:

```
GET /v1/user_profiles/{id}
```

A request that lists user profiles returns the same field empty: `null` in JSON, `None` in Python and Rust, `nil` in Ruby, and `Optional.empty()` in Java. Reading the status of several customers therefore takes one retrieval per profile.